For a coding bootcamp's homework helper, a developer has been gluing "act like a Python tutor" onto the front of every student question. The Claude API has a dedicated place for that sentence. In the Anthropic Python SDK, a role (a description of who Claude acts as) is set through the `system` parameter of `client.messages.create`, separate from `messages`:

```python
client = anthropic.Anthropic()

message = client.messages.create(
    model="claude-opus-5-6",
    max_tokens=1024,
    system="You are a helpful coding assistant specializing in Python.",
    messages=[
        {"role": "user", "content": "How do I sort a list of dictionaries by key?"}
    ],
)

print(message.content)
```

This request goes to Claude Opus 5.6, whose model string is `claude-opus-5-6`. The student's question stays alone in the `user` message, and the reply is read from `message.content`. A role in the system prompt focuses Claude's behavior and tone, and one sentence is enough to make a difference.